Partway through connecting Claude to her university department's staff login, Dr. Okafor, an Owner on an Enterprise plan, lands on screens carrying a company name she doesn't recognize: WorkOS. She pauses, wondering if she followed a wrong link.

She is in the right place. WorkOS is Anthropic's provider for domain verification and single sign-on (SSO) setup, so administrators are taken through a WorkOS setup flow when they configure SSO and provisioning features. This applies to Claude Team and Enterprise plans and to Claude Console organizations. More details appear in Anthropic's Subprocessor List at trust.anthropic.com/subprocessors.

For help with her Identity Provider (IdP), the service her staff use to log in to third-party applications, she can look it up in the WorkOS Integration documentation at workos.com/docs/integrations and then continue the flow.